A game studio's tools programmer wants his agent's shell commands approved automatically, apart from one script, `foo.sh`. He worries that approving the whole shell means the script gets through too.

The Claude Agent SDK for Python lets him have both. `allowed_tools=["Bash"]` auto-approves the Bash tool. A `PreToolUse` hook, a Python function invoked by the Claude Code application, can still deny a particular command.

```python
from claude_agent_sdk import ClaudeAgentOptions, HookMatcher

async def check_bash_command(input_data, tool_use_id, context):
    if "foo.sh" in input_data["tool_input"].get("command", ""):
        return {
            "hookSpecificOutput": {
                "hookEventName": "PreToolUse",
                "permissionDecision": "deny",
                "permissionDecisionReason": "Command contains invalid pattern: foo.sh",
            }
        }
    return {}

options = ClaudeAgentOptions(
    allowed_tools=["Bash"],
    hooks={"PreToolUse": [HookMatcher(matcher="Bash", hooks=[check_bash_command])]},
)
```

With these options passed to `ClaudeSDKClient`, the command `./foo.sh --help` is blocked even though Bash is on the allowlist. A safe command such as `echo 'Hello from hooks example!'` contains no forbidden pattern and still runs.